**Planning memo: three decisions before offering personal logins on self-hosted Claude Managed Agents**

A self-hosted Claude Managed Agents server accepts one shared server API key by default. With single sign-on configured, terminal login lets every developer authenticate through the OpenID Connect identity provider and run the `ant` CLI as themselves. Three points are worth settling first.

**Who owns which work?** The administrator registers an application in the identity provider and adds it to the issuer entry, the block under `auth.issuers` that describes the provider. Each developer then logs in with `cma-server-admin login` and points `ant` at the server through `ANTHROPIC_BASE_URL`. The administrator's half is done for the server, and the developer's half is repeated by every person.

**How should expired tokens be handled?** The answer is set in `login_scopes`. That list must contain the scopes the provider needs in order to issue a token with an `aud` claim found in the entry's `audiences`. The list below leaves renewal to the developer, who runs `login` again when the token expires:

```yaml
login_scopes: [openid, cma-server.access]
```

This version has the `ant` CLI renew the token:

```yaml
login_scopes: [openid, cma-server.access, offline_access]
```

**Will people also use the console on the server?** If so, the application registered for terminal login is the one that signs them in there. Enabling terminal login doesn't complete the console's sign-in, so the plan should list that setup as a separate task.